One request builder in a screenplay-feedback service has to support Claude Fable 5, Claude Fable 5.1 and Claude Fable 5.2, and its author has begun writing three separate configurations.

Much of that can be shared. On all three, thinking is always on. Prefill (supplying the start of the model's reply) and sampling parameters (controls on output randomness) are unsupported, so the builder omits them. A response can end with the `refusal` stop reason, which the service must handle. The cache minimum is 512 tokens. The models use the same tokenizer, with 1M context and 128K max output. Claude Fable 5.2's default effort is `high`. Branches are still needed for each release's breaking changes, such as forced tool use.

The Python SDK reports live limits:

```python
m = client.models.retrieve("claude-fable-5-2")
m.max_input_tokens   # context window
m.max_tokens         # max output tokens
```